Exposed credentials, revealed confidential information and material that enables social engineering attacks can all potentially come out of an AI agent that has been manipulated, even one that is well secured. A control on what the agent produces is meant to stop sensitive data from leaking and harmful content from being generated. Anthropic's guide "Zero Trust for AI agents" gives this role to output filtering.